The owner of a bakery in Glasgow has never hired a lawyer and now faces a staff dispute. She does not know where to start looking.

During setup of the employment-legal plugin from Anthropic's claude-for-legal repository, she chooses "Non-lawyer without regular attorney access." The cold-start-interview skill then has Claude point her to the professional regulator, because most offer a lawyer referral service as the fastest starting point. It names the state bar in the US, the SRA or Bar Standards Board in England & Wales, and the Law Society in Scotland, Northern Ireland, Ireland, Canada and Australia, or the local equivalent. For her, that is the Law Society in Scotland. Many offer free or low-cost initial consultations.

For small businesses, the skill also mentions local law school clinics and equivalents like SCORE mentors in the US. For individuals, it names legal aid organizations.